**Q: I built a remote MCP server for my department. Can I add it to our company's Claude organization myself?**

That depends on your role. Anyone can build and host a connector using remote MCP (Model Context Protocol), but adding it to an organization as a custom connector is restricted.

On a Team plan, only Owners and Primary Owners can add custom connectors. On an Enterprise plan, Owners and Primary Owners can add them, and so can people with a custom role that includes Manage access to Libraries.

If you hold none of those roles, give the server's URL to someone who does. After that person adds the connector to the organization, you and your colleagues each connect to it and enable it individually.